**Keeping Claude Managed Agents setup under version control**

Agents and their sandbox environments in Claude Managed Agents are meant to live as files, for example `agents/<name>.md` and `environments/<name>.yaml`. Their IDs are recorded in `claude-lock.json`, which stays beside the files; without it the next sync creates duplicates. The sync is done by the `ant` CLI, version 2.18.0 or later, through `ant apply`. This preview form prints the plan and changes nothing:

```sh
ant apply --dry-run -v agents/<name>.md environments/<name>.yaml
```

Dropping `--dry-run -v` gives the form that asks and then creates.